# Self-test: names and releases in the TypeScript Bedrock SDK

Each item gives a name or a change connected with `@anthropic-ai/bedrock-sdk`, Anthropic's TypeScript SDK for Amazon Bedrock. Recall the release before reading the answer.

**1. `claude-sonnet-5-5`.** This model was added in version 0.34.0, dated 2026-09-28.

**2. Claude Opus 4.1.** Version 0.30.0 (2026-06-05) marked it as deprecated. An earlier release, 0.24.0 (2025-08-05), had removed older deprecated models, so marking and removing appeared as separate kinds of change.

**3. `execution_identity`.** It was added to Managed Agents agents in version 0.35.0 on 2026-10-14.

**4. The Bedrock Mantle client.** Version 0.28.0 (2026-04-07) created it. The following feature release, 0.29.0 (2026-04-23), made the Mantle client use the auth header.

**5. Installing from GitHub.** Direct installation of the package from GitHub was allowed in version 0.5.0 (2023-11-21), early in the SDK's history.

**6. Importing `package.json`.** Support for importing `package.json` from each package came much later, in version 1.3.0 (2026-12-09).

**Applied question.** A project is pinned to version 0.29.0. Which of these changes does it predate? It predates the deprecation mark on Claude Opus 4.1 (0.30.0), the addition of `claude-sonnet-5-5` (0.34.0), `execution_identity` on Managed Agents agents (0.35.0) and the `package.json` import (1.3.0). It comes after GitHub installation (0.5.0), the removal of older deprecated models (0.24.0) and the creation of the Mantle client (0.28.0), and it is the release that moved that client to the auth header.